**Textbook passage: two controls on what a Claude Managed Agents agent may do**

An agent in Claude Managed Agents acts through a toolset. The Java SDK models it as `BetaManagedAgentsAgentToolset20260401Params`, found in `com.anthropic.models.beta.agents` and attached with `.addTool(...)` on `AgentCreateParams.builder()`. The toolset builder has two entry points: a single `.defaultConfig(...)` and a repeatable `.addConfig(...)`. Anthropic's minimal Java example uses each one for a different control.

The first control is availability. Through two `.addConfig(...)` calls the example disables `web_fetch` and `web_search`. The test for enabling either tool is the job description: if the job as written needs the web, the tool is switched on. A broad brief such as "help with whatever comes up" does not pass that test. In that case both tools stay off, and the user is told how to switch them on.

The second control is approval. The example makes the `auto` permission policy the default for the toolset, which takes Java SDK 2.63.0 or later:

```java
var defaults = BetaManagedAgentsAgentToolsetDefaultConfigParams.builder()
    .permissionPolicy(BetaManagedAgentsAutoPolicy.builder().build())
    .build();
```

`BetaManagedAgentsAutoPolicy.builder().build()` is complete as written, with no arguments, and `defaults` is what `.defaultConfig(...)` receives.

Availability is written into the toolset, while approval continues at run time. Under `auto`, a call can halt until the developer responds, and the response is sent from the loop that streams the session's events. An unwatched run responds with `deny`. Responding with `allow` to every paused call is never acceptable.